In Claude Managed Agents, the `deployment.archived` webhook (beta) follows from these cases:

- The deployment is archived directly.
- The deployment's agent is archived.
- The agent is deleted and the deployment has a schedule, in which case archival happens at the next scheduled run.

A deployment without a schedule is not archived automatically when its agent is deleted.